The cache read rate in Claude's prompt caching depends on the model and is expressed as a percentage of that model's base input price. Claude Opus 5.6, Opus 5.5, Sonnet 5.6 and Sonnet 5.5 charge 5%. Claude Fable 5.2, Fable 5.1, Mythos 5.2 and Mythos 5.1 charge 2.5%. Other Claude models charge 10%. On Claude Opus 5.6, for example, 5% of the $4 base input price gives $0.20 per million tokens.